A new paralegal on a patent litigation team is asked to line up each part of a client's patent claim against a competitor's product, piece by piece, in a table. She is warned it will eat her week.

That table is a claim chart: it maps each element of a patent claim against earlier inventions or products. Anthropic's case study on Solve Intelligence notes that producing a single one by hand took days of reading, citing and formatting. With Solve Intelligence, which uses Claude, a strong first pass at comparing a patent with earlier inventions and products now takes minutes, according to the same case study. It is described as a first pass, so the attorney still reviews the result and makes every call on it.